**Worked example: from dataset to evaluated model with Hugging Face Skills**

A developer working in Claude Code wants to build a dataset, fine-tune a language model on it and evaluate the result. She uses Hugging Face Skills, a Claude marketplace plugin whose skills respond to natural language prompts. Each prompt below is one of the examples given in the plugin's listing.

She begins with data and types "Create a new dataset for instruction tuning". To inspect a dataset's contents she follows with "Query this Hugging Face dataset with SQL", since the listing says the plugin can create and manage datasets with SQL-based querying.

Training comes next, with the prompt "Train a model on my dataset using SFT". SFT is one method that the model training skill covers, and she could also have worked with DPO, GRPO, or Reward Modeling. According to the listing, training and fine-tuning use TRL with cloud GPU infrastructure. The plugin's listed key features include cost estimation tools, multi-GPU support, real-time training monitoring and automatic model saving to the Hugging Face Hub, all of which bear on this stage.

With a trained model in place, she asks the plugin to "Run evaluations on my model and update the model card". If she then wants the model for local deployment, GGUF conversion is also a listed feature.

The listing states that dataset work, training and evaluation all happen without leaving Claude Code, and it makes the same claim for tracking experiments and publishing research papers.